**The top-of-page description on custom eval pages**

The top-of-page description tells a reader what a custom eval or hillclimb page in the `claude-api` skill is. It lists the flow, cases x reps (how many cases, and how many repeated runs of each), the grader and the model, including whichever of them exist yet. It also gives the build time and one plain sentence on what the page shows. Where a score appears, the page states what it measures and which way is better.